A wedding photographer needs to bill a couple, freshen up her work history for an agency, and find out what papers another country wants before it will let her stay there. None of this involves filling in boxes on an official form yet.

Basic Docs, a plugin on the Claude marketplace, is mainly presented as a way to fill out government forms with Claude, but its listing adds other uses: "Ask what a visa asks for, or make an invoice or a résumé." With the plugin added, she can ask Claude in the chat what a visa requires, then have an invoice made for the couple and a résumé made for the agency. The listing cautions that Basic Docs is not legal advice and that it hands nothing in.